**Q: Our JWKS is public already. Isn't that enough for `auth.claude.com` to trust client assertions signed with our keys?**

Publishing the JSON Web Key Set is part of your identity provider's job, but your organization also has to register the provider. In Claude Platform OAuth, which is in beta, that happens through Workload Identity Federation, the Claude Console feature where your organization registers its identity provider so that Anthropic accepts JWTs signed with your keys. When a client assertion (the short-lived JWT that authenticates your OAuth app) arrives, `auth.claude.com` checks it against the keys registered for that issuer and against your app's settings. An assertion that fails a check at the PAR or token endpoint gets `invalid_client`, and **Client authentication history** in the Claude Console shows which check failed.